**Surfacing risks hidden in proposals**

A long contract with a lengthy cancellation notice, a fee placed deep inside a proposal, and a feature that needs a minimum headcount can all affect a vendor decision. Claude can call these out as red flags next to the comparison spreadsheet it builds, then match vendors to priorities. In the payroll example on Claude Academy, it suggested WorkForce Central's flat rate for a company certain of scaling past 30 employees that year, and noted that TeamSync HR cost the most but had the tightest Slack integration.